# Questions and answers on the layout of the Claude API's beta Vaults API

**Where is the Vaults API documented?**
It appears in the Claude API reference on platform.claude.com, in the beta section.

**What does it manage?**
It manages vaults and the credentials inside a vault. Endpoints for vaults fall under `/v1/vaults`. Endpoints for credentials are nested one level deeper, under `/v1/vaults/{vault_id}/credentials`, where `{vault_id}` identifies the vault.

**Do vaults and credentials support the same operations?**
Six operations are common to both: each resource can be created, listed, retrieved, updated, deleted and archived. Credentials add one more, so the Vaults API has six vault endpoints and seven credential endpoints, thirteen in total.

**What is the extra credential operation?**
It is named "Validate an MCP OAuth Credential". The request uses POST:

```
POST /v1/vaults/{vault_id}/credentials/{credential_id}/mcp_oauth_validate
```

**Which identifiers does validation need?**
The path takes two. `{vault_id}` names the vault, and `{credential_id}` names the credential within it. The fixed segment `mcp_oauth_validate`, written in lowercase with underscores, comes last.

**Can a vault be validated in the same way?**
The Vaults API has no validation endpoint for a vault. Validation of an MCP OAuth credential is the one operation that exists on the credential side and has no match among the six vault operations.